Claude Science gained a sharing feature when Anthropic moved it from a standalone app into Claude, a change announced on December 15, 2026. On Team and Enterprise plans, a user can share their Claude Science work so that colleagues can pick up where that user left off. Anthropic presented this as one way the move makes the product easier to use.